Two web addresses are reached by the connectors in Claude's Voiceflow plugin: mcp.voiceflow.com and www.voiceflow.com. A connector here is an included component that connects to a given host, and each address has its own. For mcp.voiceflow.com, the connector is called simply "Voiceflow", the same name as the plugin. For www.voiceflow.com, it is called "Voiceflow Knowledge". The claude.com marketplace listing for the plugin names these two connectors.